Callum inherited a fleet of Macs running Claude Desktop that already get Claude Code managed settings, and some have both an MDM policy and a leftover managed settings file. He needs to stop scripts in SSH and WSL HTML previews, and a colleague's notes say to always change `parentSettingsBehavior` to `"merge"` at the same time.

That advice applies only to computers that receive no Claude Code managed settings yet. Because Callum's machines already have them, he adds one entry to the existing settings:

```json
"disableRemotePreviewScripts": true
```

He leaves `parentSettingsBehavior` exactly as it stands there. On the Macs with more than one MDM policy or managed settings file, the entry goes into the highest-ranked one.